**Shortest Python snippet to print the instructions Claude is working under in a given Slack channel?**

Retrieve the channel through the Claude Tag API with inherited values turned on, then read `settings.instructions`:

```python
client = anthropic.Anthropic()

channel = client.beta.organization.claude_tag.slack_channels.retrieve(
    "slch_011CZkZmRt4vNq8sHbYw2KdX",
    include_inherited=True,
)

print(channel.settings.instructions)
```

Replace the `slch_` ID with your channel's, which a lookup by Slack ID gives you. The `include_inherited=True` argument makes the response show the settings that apply in the channel, and instructions join the text from every level. The API is in beta and open to Claude Enterprise organizations only. Put an Enterprise Admin API key in `ANTHROPIC_API_KEY`; the `read:claude_tag` scope is enough.